**Troubleshooting: the lead agent is doing expensive reading, or cannot verify results**

*Applies to Claude Managed Agents multiagent sessions (beta), Python SDK, with a lead on `claude-opus-5-6` and a cheaper worker on `claude-haiku-5-5`.*

**Symptom: reading is not reaching the worker in workflow runs.** Delegation has two paths: `subagents` (threads) and `workflows` (runs for work with many pieces). Each path has a separate `predefined_agents` list and a separate `inline_agents` setting, so inspect both. This lead configuration sends reading to the worker on either path:

```python
multiagent={"type": "multiagent_20261001",
            "subagents": {"type": "enabled", "predefined_agents": [worker.id, {"type": "self"}],
                          "inline_agents": {"type": "disabled"}},
            "workflows": {"type": "enabled", "predefined_agents": [worker.id],
                          "inline_agents": {"type": "disabled"}}},
```

Note that `{"type": "self"}`, a copy of the lead, appears under `subagents` only.

**Symptom: there is no ID to put on the roster.** `worker.id` is the ID string returned when the worker is created. Call `client.beta.agents.create` for the worker first, then create the lead and place that ID next to `{"type": "self"}`.

**Symptom: the lead has no way to open cited pages.** Every agent uses the tools in its own configuration. A lead that verifies sources enables the web tools explicitly:

```python
tools=[{"type": "agent_toolset_20260401",
        "default_config": {"permission_policy": {"type": "auto"}},
        "configs": [{"name": n, "enabled": True} for n in ("web_fetch", "web_search")]}]
```

**Symptom: in a coding session, the final report repeats or trusts reviewer findings.** Review the division of labor in the lead's `system` prompt. In the specialist pattern for code changes, the lead edits the code, briefs several read-only reviewers and gives a test writer a self-contained task. Afterward it de-duplicates the findings and confirms each against the code. The fix and the summary remain the lead's responsibility.